**"If idle, delete" isn't a safe rule**

A pet-sitting marketplace removes a session as soon as its status reads `idle`. Usually that works. For sessions in which the agent was matching sitters to a long list of bookings, the call occasionally returns 400.

The matching is a workflow run in Claude Managed Agents (beta), one execution of a program that the agent wrote to run many agents. A session can be `idle` with a run still open, for example when the run is paused. With a run open, archiving or deleting the session might return 400 whatever the status, possibly with the error code `"workflow_run_open"`. It might also succeed.

The dependable sequence has two steps. First, get every run to end, either by asking the agent to stop its runs or by waiting. A paused run ends by itself only when its lifetime passes. Then send the archive or delete request once the session is `idle`.